To have a shortcut fire while the cursor is in a text field of a Claude Code dialog or panel, such as the `Other` answer to Claude's question, pick a key the field doesn't capture. A combination with Ctrl, Alt or Cmd qualifies. So does a non-typing key like Tab, Enter, Escape or an arrow. The second keystroke of a chord (a multi-keystroke sequence) also gets through once the chord has started. These three categories still trigger Claude Code keybindings with such a field focused.